Two things can be in place at once when a Claude Desktop on 3P Code session signs in over SSH to a Linux or macOS host: the host's launcher, and the host's AWS profile named by the key `inferenceBedrockProfile`. The launcher takes precedence over the profile under one condition, which is that the setting `claudeCodeProcessWrapperEnabled` is turned on.